Two engineers at a small software company are arguing over priorities. Tomás worries that one customer could see another's data because a single check in the application code gets missed. Mei wants a language model to review code as part of the build pipeline. They ask whether one tool addresses both.

The marketplace listing for the AWS Startups Solution Architecture plugin for Claude names exactly these two example problems. The first is multi-tenant SaaS isolation, meaning separation between customers who share one service, enforced in IAM (AWS's identity and access management) rather than in application code. The second is running a judgment agent, such as an LLM reviewer, inside a CI (continuous integration) path. Tomás's concern maps to the first example and Mei's to the second, so the plugin is relevant to both of them.